**I figured "Admin" key is the upgraded tier of "Developer" key on Claude Platform, and that everyone needs one or the other. Correct?**

Neither part holds. They are two kinds of key with different jobs. A Developer API key calls Claude: it is a secret that you create in the Claude Console and send with each request. An Admin API key manages an organization. Choose by the job you need done.

You might also not need a key at all, since Claude Platform has authentication methods that don't use one. Developer API keys suit two situations best: tools that need a key, and servers where no identity provider is available. If your case is neither, compare the methods under "Choose your path" on the Authentication page before creating a key.